Kenji builds an AI desktop client at a startup. Customers keep asking for add-ons to the Model Context Protocol (MCP), such as interactive screens, server discovery, skills, tasks and events. He wants a reading list of the proposals behind those add-ons.

MCP's major changes are proposed as Specification Enhancement Proposals (SEPs), and the ones typed Extensions Track are his list. There are five, all with status Final, meaning finalized with the reference implementation complete:

- SEP-1865, "MCP Apps - Interactive User Interfaces for MCP", created 2025-11-21
- SEP-2127, "MCP Server Cards - HTTP Server Discovery", created 2026-01-21
- SEP-2640, "Skills Extension", created 2026-04-23
- SEP-2663, "Tasks Extension", created 2026-04-27
- SEP-3415, "Events Extension", created 2026-10-05

Each gives a technical specification and rationale, and Kenji can open any of them on the MCP docs site at `/seps/<number>`, such as `/seps/1865`.